**I tagged Claude in our channel and got back some message about access instead of an answer. I thought that once Claude Tag was in the workspace, everybody could use it. Did I do something wrong?**

Installation doesn't always open Claude Tag to everyone. Some organizations limit Claude Tag to certain roles, so it can be installed in your team's workspace while you personally lack access. When tagging Claude Tag returns an access message, ask your admin. Two conditions need to hold before you can hand it work: Claude Tag is installed in the workspace so that it can join channels, and you have access to it in one or more of those channels.